**Checking tool names on first use of Airwallex**

Tool names should be read from the connected server's tool list and not assumed, according to Airwallex's own guidance. Applied to chasing overdue invoices, this means a check on first use that `list_billing_invoices`, `retrieve_billing_customer` and `create_payment_link` are present under those names, followed by adjustment if the production server calls them something else. Anthropic builds this check into the instructions for Claude in invoice-chase, a skill in its small-business plugin.